Tracking champions starts with deciding who counts as one, and a Common Room workspace may offer five ways to decide. A seller can name a segment. Product usage can identify power users. Closed-won opportunities supply contacts, provided Salesforce opportunities are mapped. A Spark persona of Champion or Economic Buyer can be used. Finally, a tag such as "Champion" may exist, found by calling commonroom_list_objects with objectType Tag. Proposing a champion set from whichever of these the workspace has is part of Step 0 in the Common Room plugin's `watchlist` skill.